"View only" describes every Claude chat shared with specific people by email invite on claude.ai. Recipients can read the snapshot of the conversation, but they can't reply to it, continue the chat, copy it into their own Claude account or download files from it. The sharer has no way to loosen these limits, because edit access can't be given to an invited person.